Fewer tokens used overall was the result one customer reported after giving its agent a larger context window. The customer summed up the effect as "Less overhead, more focus on the goal at hand," and said the agent ran more efficiently. The change was an increase from 200k to 500k tokens in its Opus context window, described in a quote from Anthropic's announcement of 1M context for Claude Opus 4.6 and Sonnet 4.6.